**Troubleshooting: no Claude in Chrome heading on the Claude Academy use cases page**

**Symptom.** Someone opens academy.claude.com/use-cases to find an example of organizing Google Drive or comparing products with Claude in Chrome, scans the headings, and sees none with that product's name.

**Cause.** The page sorts its examples under only three headings: Claude.ai, Claude Cowork, and "More ways to use Claude". Claude in Chrome does not head a group. Its name appears as a label on individual entries inside the third group.

**Fix.** Go to "More ways to use Claude" and read the entry titles. For files, the title to find is "Organize files in Google Drive", which covers using Claude in Chrome to put Google Drive files in order. For weighing products that appear on several websites, the title is "Compare products across sites". Both entries are labeled Claude in Chrome, both are tagged Personal, and both are listed at 15 minutes.

**If the task is of a different kind.** The page covers more than personal chores like these two. Claude Academy collects practical examples there for research, writing, coding, analysis, and everyday tasks, and the collection is intended for individuals working alone as well as for teams. A person whose task does not match a Claude in Chrome entry can browse the Claude.ai and Claude Cowork groups on the same page.